Hana is writing a configuration validator for her company's Claude integration. A colleague's tool definition lists a plain `"code_execution"` string as a permitted caller, and she needs the exact accepted values before approving it.

The field in question is `allowed_callers`, found on the web search, web fetch and advisor tools in the beta Messages API. It is optional, and it is an array rather than a single string. Each entry is one of four values: `"direct"`, `"code_execution_20250825"`, `"code_execution_20260120"` or `"code_execution_20260521"`. An undated `"code_execution"` is not among them, so her validator should flag it and ask for a dated value.

```json
{
  "type": "web_fetch_20260318",
  "name": "web_fetch",
  "allowed_callers": ["direct", "code_execution_20260521"]
}
```

The same four values apply to `web_search_20260318` and `advisor_20260301`, which lets Hana use one rule for all three tools.